**Replacing a long tool conversation with a summary at a moment you choose (Go)**

To swap earlier messages for a summary at a time your code picks, the API offers compaction on request: send the `Compaction` param, receive one `compaction` block, and put it in place of the summarized messages. Inside a tool runner from the Anthropic Go SDK, that work is done for you by `CompactBeforeNextTurn()`. The feature is in beta under the name `compact-2026-09-04`, and enabling it is your job, through the constant `anthropic.AnthropicBetaCompact2026_09_04`.

```go
// in BetaMessageNewParams:
Betas: []anthropic.AnthropicBeta{anthropic.AnthropicBetaCompact2026_09_04},

// during the run:
runner.CompactBeforeNextTurn(anthropic.BetaCompactionConfigUnionParam{})
```